**After a rewind, Claude Code printed `Restored the code, but skipped N files`. My repo has some symlinked files, if that's relevant. How do I fix the leftovers?**

It is relevant. When you pick **Restore code** or **Restore code and conversation** from the `/rewind` menu, Claude Code skips any tracked path that is a symlink or a hard link and shows that warning. The skipped files keep their current contents, so the session's changes to them are still there.

To undo those changes, ask Claude to reverse the edit, or edit the file yourself. Links aren't the only possible cause of the warning; Claude Code's error reference covers the other skip reasons and how to list the skipped files.